A stray query parameter is not ignored by the Access Transparency transparency log (beta): an unknown one makes the Compliance API reject the call, as does an invalid endpoint parameter. Rejection also follows when `anthropic-version` is empty or not an available version, when `organization_id` is malformed or a parent-organization key omits it, and when the Compliance API is off. One subtler trigger is a key covering the entire parent organization when only your organization, and not the parent, has the Compliance API enabled. All of these return `400`.